BrightHire, according to its listing in the Claude marketplace, retrieves and analyzes hiring data of several kinds. Among them are the context and prep materials for scheduled interviews, along with AI-generated notes and post-interview summaries. The listing also names structured interview guides, which contain questions and competencies, and job descriptions for open positions.